**Q: Which writable settings went from string to object in Anthropic Terraform provider 0.2.0?**

A: Version 0.2.0 (2026-12-15) replaced string values such as `effort = "high"` with objects such as `effort = { high = {} }`. The writable settings affected are these:

- On `anthropic_beta_agent` and `anthropic_beta_bedrock_agent`: `model.effort`, every `permission_policy`, and `user_input` under `web_fetch.url_sources`.
- On `anthropic_beta_agent` also: `inline_agents` under `multiagent`.
- On `anthropic_beta_claude_tag_slack_channel` and `anthropic_beta_claude_tag_slack_workspace`: `settings.guest_policy` and `settings.reply_mode`.
- On `anthropic_compliance_settings`: `state`.

Some read-only attributes and data source attributes changed in the same way, which affects the expressions that read them.